A developer advocate shares useful Claude conversations with conference attendees, most of whom are not signed in. Her manager, Bea, wonders whether those shared chats get opened at all and has been asking attendees by survey. The Claude Compliance API follows chat sharing through snapshots, the shared copies of a chat.

```
GET /v1/compliance/activities?activity_types[]=claude_chat_snapshot_created&activity_types[]=claude_chat_snapshot_viewed&activity_types[]=claude_chat_snapshot_deleted
```

`claude_chat_snapshot_created` is recorded when a user creates or shares a snapshot, and `claude_chat_snapshot_deleted` when a user deletes or unshares one. `claude_chat_snapshot_viewed` answers Bea's question, because it covers authenticated views as well as public, unauthenticated ones. Viewing the conversation itself in Claude.ai is a different type, `claude_chat_viewed`.